**Onboarding doc I'm editing says the Developer Console got "two new tabs" in late June 2024. Accurate?**

The count is one short. The June 27, 2024 update to Anthropic's Developer Console added three tabs: Usage, Cost, and Rate Limits. Usage and Cost were announced together as the place to view API usage and billing, which may explain why your doc counted two. Rate Limits was the third, and it let developers view the API rate limits currently in effect for them. A corrected sentence could read: "On June 27, 2024, the Developer Console added Usage, Cost, and Rate Limits tabs, the last of which showed current API rate limits."